A recruiting platform routes all Claude calls through one gateway. It has just finished testing a dedicated workspace for a staffing agency that holds its own bucket, and the agency confirmed that objects arrived. The gateway's developer plans to send the agency's identifier once at startup and omit it afterward.

That plan needs changing. After a customer-linked workspace with Enterprise Frontier Safeguards (EFS) on Claude Platform is verified, the customer's requests go through the linked workspace, with the customer's user profile ID on every request.

The gateway therefore does two things for each agency call: it routes the call to the linked workspace, and it includes the agency's user profile ID. Routing matters because an unlinked workspace accepts the agency's requests too, but applies its own key, bucket, and retention settings to the data.